How many students are leaving, how many are arriving, and which files need attention first? An immigration clinic director needs those answers before planning the next term. In the legal-clinic plugin from Anthropic's claude-for-legal repository, the `/semester-handoff` skill builds a cohort summary whose template begins with four counts: departing students, incoming students, active cases transitioning, and cases closing at semester end with no transition. Below the counts comes a Transitions table with one row per case:

```markdown
| Case | Outgoing | Incoming | Practice area | Urgency |
|---|---|---|---|---|
| [case_id] | [name] | [name or TBD] | [area] | [standard / deadline within 2 weeks / urgent] |
```

Urgency takes one of three ratings: standard, deadline within 2 weeks, or urgent. The director can scan that column to see which cases cannot wait.